**I duplicated my repo with `cp -al` to save disk space, and Claude Code won't create a worktree in the copy. What's the objection?**

The objection is to the `.git` folder. Claude Code 2.1.323 changed worktree creation to refuse checkouts whose `.git` folders are links or hold hard links. The changelog gives two examples, `cp -al` copies like yours and git-new-workdir layouts, though the rule is about the links themselves and not just those two methods. The recommended alternative is a plain clone, so clone the repository normally and create the worktree from that checkout.